A core facility manager uses Claude in a chat to process results, but she has to sit there prompting each step. The moment she leaves for the microscope room, progress stops.

AI Fluency for Scientists, a Claude Academy course in beta, explains why: in a chat the person directs every step, so the AI saves time only while that person is present. The section "Learn to work agentically" teaches the alternative, which is handing over a whole workflow and knowing whether the result can be trusted. She would finish it with two things: a tested skill that carries out part of her work the way she would do it, and an agent that reports on her field each week.